**Self-test: numbers and labels in the full claude-api eval viewer**

Each item describes something seen in a `report.html` built by `build-report.mjs`, the claude-api skill's full eval report viewer. The runner is the script that runs the app on each input and emits grades and performance fields.

**1. A cost column in the Eval table shows `$0.000` for every case. Was the run free?**
That reading is wrong. A perf column filled with `$0.000` or `0` means the runner did not emit the field.

**2. A metric column shows dashes. What should be inspected?**
The shape of `grade`. Each declared metric column should hold a number when a passing case and a failing case are opened, and dashes appear when `grade` is not a `{metric_id: number}` dict.

**3. The colour scale marks the slowest variant as the best. What went wrong?**
Latency is lower-is-better, like cost and error rate, and the report is presenting it as higher-is-better. Anyone opening the page would first conclude the opposite of what the data shows.

**4. A y-axis tick on the Summary chart reads `6.838607594936709`. What is absent?**
A formatter. Ticks should be short and readable.

**5. The metric panel above the Eval table shows an id such as `m2_x` that nobody can interpret. What does it need?**
A `label`, so that the panel reads cleanly without explanation.

**6. Where are such problems fixed, and what follows?**
They are fixed in `_state.json` or in the runner's `grade` output, and then the report is rebuilt.